A new IT administrator at a logistics firm is asked to stop the desktop app from sending crash reports and feature-usage data. He starts drafting a settings file to push to each machine, then learns that the company's devices receive their configuration from Anthropic's Enterprise Admin Console.

For Claude Desktop on third-party (3P) deployments configured this way, the console is where telemetry is controlled. He opens the console's **Telemetry & updates** page and turns the telemetry categories on or off there. Those categories include essential telemetry, which is crash reports, error stack traces, and performance timings, and non-essential telemetry, which is product analytics.

If some devices also carry a managed profile, he should first check which settings apply on such a device instead of assuming the profile's keys take effect. An app configured from the console also keeps contacting Anthropic for its configuration and for sign-in.